**Using a different advisor for one Claude Code session**

A developer may want Opus to act as the advisor, the model Claude calls on for guidance mid-task, for a single run while keeping the default saved in `advisorModel`. Claude Code handles this at launch with a flag that takes precedence over the setting for that session only. Searching `claude --help` won't turn it up, because it is left out of that output. The flag is `--advisor`:

```bash
claude --advisor opus
```

The advisor feature is deprecated and turns off in January 2027. Setting `CLAUDE_CODE_ENABLE_DEPRECATED_ADVISOR` to `1` and restarting keeps it usable, on Claude Code v2.1.353 or later.